**Checking that cell filtering makes biological sense**

Whether a round of filtering on single-cell RNA-seq data makes biological sense is judged by looking at the quality control plots from before and after the filtering. Claude is instructed to do this review every time, under the best practice "Inspect visualizations". The instruction comes from single-cell-rna-qc, one of the skills in the bio-research plugin of Anthropic's knowledge-work-plugins GitHub repository, whose pipeline generates before/after plots with threshold overlays.